An application built on one particular Claude model may eventually need a different one, because Anthropic regularly retires older models when it launches safer and more capable models. A developer maintaining such an application, for example on Claude Platform on AWS, can check whether the model is deprecated and which replacement Anthropic recommends. All API deprecations and their recommended replacements appear on Anthropic's Model deprecations page.